**Asking nicely for less deliberation**

The system prompt of a parcel-sorting assistant is full of lines such as "don't overthink this." Its author, who works with the Java SDK, hopes these will make Claude Opus 5.6 spend less on simple address corrections, and he wants something he can set and measure instead.

The Claude API offers effort, the main control for how much Claude Opus 5.6 thinks. It is a request parameter, and its spelling depends on the language:

| Where | Name |
| --- | --- |
| Claude API | `output_config.effort` |
| Java and PHP SDKs | `outputConfig.effort` |
| C# and Go SDKs | `OutputConfig.Effort` |

In his Java service, he sets `outputConfig.effort`. The default is `medium`, which is the place to start. From there he tests several levels on real addresses, `low` among them, and compares quality, tokens, and cost per task.